**We like to put vendor services behind our own domain. I figured I'd add a DNS record or reverse proxy that forwards to Claude for Government and use that as Claude Desktop's bootstrap address. Fine, right?**

That setup won't work, because sign-in fails through it. Any alias your agency creates itself, whether a DNS record, a redirect, or a reverse proxy under your domain, is unusable as the value of `bootstrapUrl`, the setting that connects Claude Desktop to Claude for Government. Two checks stand in the way. Claude Desktop only accepts sign-in addresses that are on the host named in `bootstrapUrl`, and Claude for Government only answers sign-in on the host your agency was provided. An alias can't satisfy both, so enter the provided host unchanged.